A team that has stopped using a Claude Enterprise MCP tunnel may still find its stack running on the cluster or host, with the tokens and the certificate authority (CA) stored alongside it. That is the expected state of any tunnel that has not been removed. Clearing it takes the tunnel removal procedure, and a removed tunnel is gone permanently.